**Q: Quick check on `anthropic_beta_bedrock_agent`: the entries in `multiagent.coordinator.agents` only give me an ID and a version, not each agent's full definition?**

Correct. In this data source of the Anthropic Terraform provider, which reads a Managed Agents agent on Amazon Bedrock, every entry of `multiagent.coordinator.agents` contains an object named `agent` with two read-only fields. `id` is a String and `version` is a Number. The documented schema paths are:

```
multiagent.coordinator.agents.agent.id
multiagent.coordinator.agents.agent.version
```

Note the extra level: the two fields sit inside `agent`, not directly on the list entry. The list names the agents that the coordinator may spawn as session threads, each resolved to a specific version, and `version` carries that version number.